Nightly, a community radio station's agent assembles programme schedules, and the volunteer sysadmin wants a cron job that lists the files tied to last night's run. The machine has no Anthropic SDK, only an HTTP client and Anthropic's `ant` command-line tool.

The run is a Claude Managed Agents session, and its files are listed by filtering the file list on `scope_id`, set to the session's ID. Managed Agents is in beta, and this filter requires its beta header, supplied explicitly. A raw HTTP request sends:

```
anthropic-beta: managed-agents-2026-04-01
```

With the CLI, the same value goes in a `--beta` flag:

```bash
ant beta:files list --scope-id "$SESSION_ID" --beta managed-agents-2026-04-01
```

Here `$SESSION_ID` is a shell variable holding the session's ID. The requirement applies only to the scoped listing; the Files API is otherwise out of beta and needs no header.